# Troubleshooting: `PowerShell started no program` in a Claude Code hook

**Symptom.** On Windows without Git Bash, Claude Code blocks a tool call or a skill's injected command. The error says Git Bash wasn't found and also includes `PowerShell started no program`. The failing hook is a command hook on `PreToolUse`, `PermissionRequest`, or `PreSkillShellCommand`.

**Cause.** The hook ran in PowerShell, and its `command` holds only quoted strings:

```json
"command": "\"C:\\Tools\\guard.exe\""
```

PowerShell prints such a value instead of running it, so `guard.exe` never starts.

**Fix.** Choose by what the hook is supposed to do.

1. **Print text, such as JSON.** Add `"shell": "powershell"`. The hook then exits 0.
2. **Run a `.ps1`, `.cmd`, or `.bat` file, or a `.exe` whose path contains a variable.** Add `"shell": "powershell"` and put the `&` operator in front of the quoted path. Write environment variables as `$env:CLAUDE_PROJECT_DIR`. `$HOME` stays as written.
3. **Run one `.exe` at a path with no `$`.** Delete the inner quotes and switch to exec form, where the program goes in `command`, its arguments go in `args`, and Claude Code starts it with no shell. Write `"args": []` when there are no arguments. Add `"onFailure": "block"` (Claude Code v2.1.295 or later). If you omit it, the call can go ahead when the program fails, is missing, or times out.
4. **Run a script written for Bash.** Install Git for Windows (https://git-scm.com/downloads/win). If Git Bash is already installed somewhere Claude Code doesn't find it, set `CLAUDE_CODE_GIT_BASH_PATH` instead. Start a new session afterward.